A platform engineer, Sofia, supports developers whose Claude Code sessions go through a Claude apps gateway. One of them forwards an odd token and asks whether his access was revoked:

```text
capability_rejected: prompt_too_long
```

The token is about size. A Claude apps gateway reports it when a cloud upstream rejects an oversized request in the provider's own error shape. Claude Code treats it the same as `Prompt is too long`, which means the conversation plus attached files exceeds the model's context window. The developer can run `/compact` to summarize earlier turns or `/clear` to start fresh.

Sofia should also ask which version he runs. Before v2.1.228, Claude Code didn't recognize the token, so auto-compact, the automatic summarizing that normally prevents this error, didn't trigger on it.